**What should my prompt say if I want personas out of Claude? "Make personas" feels too thin.**

Start by telling Claude what you are trying to understand about your customers. Then ask for data-driven personas with journey maps that show where people struggle. Claude Academy's example prompt goes further. It asks Claude to work out the customer types from actual behavior and problems, then build an interactive artifact for exploring each persona's journey, goals, frustrations and real customer quotes. It requests a professional, elegant design because the artifact will be shared with others. It closes by telling Claude to analyze thoroughly, outline carefully and validate its work.